**Replacing pasted agendas with a direct connection**

Every Monday, Tomasz, a freelance translator, copies his week's events out of Google Calendar and pastes them into Claude to plan around deadlines. Claude's Google Calendar connector removes the copying, because it lets Claude read the calendar itself. To set it up:

1. Open the Connectors directory at claude.ai/customize/connectors.
2. Find **Google Calendar** and select it to open its page.
3. Select **Connect**, **Connect to Claude**, or **Add**, whichever the page shows.
4. Sign in to the Google account and grant the requested permissions.

Back in Claude, Tomasz can confirm that it worked: Google Calendar appears in his connectors list at claude.ai/customize/connectors/yours with no **Connect** button. On Team and Enterprise plans, an Owner or Primary Owner has to enable the connector for the organization before it appears in the connector list.